**`claude --debug`**

The `--debug` flag starts Claude Code with debug logging, which lets you confirm that your network configuration loaded before you send a request.

```bash
claude --debug
```

The output doesn't print in the terminal. Claude Code writes it to `~/.claude/debug/<session-id>.txt`, where `<session-id>` identifies the session. To choose the log's location yourself, pass `--debug-file <path>`, and the debug output goes to that path instead.